**In an organization with restricted Claude Tag Bundle changes, does swapping one plugin for another at least remove the old one?**

No. The Claude Tag API (beta, Claude Enterprise organizations only) judges a replacement of repositories or plugins by whether it adds anything or only removes. A swap does both, and a request that both adds and removes is refused whole, so the old plugin stays. A removal-only request is judged separately, and whether it's allowed depends on the restriction.

Credentials and domain entries follow a stricter rule. Adding or updating one always counts as a request that adds, even when the change narrows access or blocks it.